`BetaAssistantMessageParam` carries Claude's own turn back into the history when C# code takes over messages in the Claude API's beta tool runner. Its `Content` is a `BetaMessageContentParam` built by serializing the `Json` of each block in the response. It goes first in the `runner.PushMessages(...)` call. A `BetaUserMessageParam` holding the tool result in a `List<BetaContentBlockParam>` comes next, and any follow-up user message comes last. Here `toolResult` is the block your code built after running the tool on a `tool_use` turn.

```csharp
runner.PushMessages(
    new BetaAssistantMessageParam
    {
        Content = new BetaMessageContentParam(
            JsonSerializer.SerializeToElement(
                message.Content.Select(block => block.Json).ToArray()
            )
        ),
    },
    new BetaUserMessageParam { Content = new List<BetaContentBlockParam> { toolResult } },
    new BetaUserMessageParam { Content = "Please be concise in your response." }
);
```